Memory import, the Claude feature that brings memories over from other AI providers, is experimental and still in active development. At this stage, Claude may not always successfully incorporate imported memories. The warning applies to the new memory experience and to the legacy one alike. Memory imports are available for Free, Pro, Max, Ultra, Team, and Enterprise plans on the web and Claude Desktop.